Which rate limits apply when a workload calls the Claude API without an API key, using a credential obtained from its own identity provider's JWT? The limits of the workspace that the credential is scoped to. Usage attribution follows the workspace too, exactly as it does for an API key. The credential here is a federated token, the short-lived access token issued through Anthropic's Workload Identity Federation.